**Q: I assumed that revoking a Claude Code runner pool key only stops the key, and that tokens already issued under it have to be revoked one at a time. Is that how it works?**

It isn't. Revoking a Claude Code runner pool key also revokes every runner token and session token delegated from that key, so those tokens need no separate revocation.

The Claude Compliance API records a credential revocation as a `claude_code_credential_revoked` activity in `GET /v1/compliance/activities`. There, `jti` holds the identifier of the revoked credential and stands for a revocation of the credential plus its delegates. The `credential_type` field describes only the target, such as `runner_pool_key`, and does not enumerate the runner and session tokens that were revoked along with it.